The brand team at a retailer has finished packaging its colors, fonts and logos as a plugin in a Git repository, and the workspace admin wants every employee's Claude decks to follow it. Her organization manages Claude Desktop on third-party (3P) through the Enterprise Admin Console, where she can declare the plugin an organization design system, a brand that reaches all users her settings cover.

1. Under **Organization settings > Desktop 3P > Plugins**, she adds the marketplace and enters the full 40-character commit in **Ref**.
2. Under **Organization settings > Desktop 3P > Capabilities**, she lists the plugins in the **Design systems** row, written as `plugin@marketplace`, such as `acme-design-system@acme-brands`.
3. She clicks **Save changes**.

The first plugin in the row is the default. **Artifacts** must be on, along with **Design**, **Slides**, or both (**Design** before Claude Desktop 6.6395.0).